Reaching for the mouse slows down a backend programmer who moves between screens dozens of times a day, and he wants to know how a tracker could be driven from the keys alone. The Canopy build plan defines shortcuts for that. It is the specification for a JIRA-like app in `prompts/canopy/BUILD_PLAN.md`, in Anthropic's archived repository anthropics/riv2025-long-horizon-coding-agent-demo.

Four shortcuts are global. Cmd+K opens global search, Cmd+[ toggles the sidebar, C creates an issue when the user is not in an input, and / focuses the filter input. Navigation uses two keys in sequence: G then B goes to the Board, G then L to the Backlog, G then R to the Roadmap, and G then S to Settings. If he forgets one, the ? key displays the shortcuts reference in a modal.